# Choosing a URL and credentials for Create Agent

The Create Agent call of the Managed Agents beta has examples for three platforms: the Claude API, Claude Platform on AWS, and Google Cloud (Anthropic managed). All three examples post an identical JSON body and send `anthropic-version: 2026-10-21` and `anthropic-beta: managed-agents-2026-04-01`. What varies is the URL, the way you authenticate and the way the workspace is identified.

**If you call the Claude API directly,** post to `https://api.anthropic.com/v1/agents`. The example sends four headers: the version and beta headers above, `Content-Type: application/json`, and `Authorization: Bearer $ANTHROPIC_API_KEY`.

**If you use Claude Platform on AWS,** post to `https://aws-external-anthropic.$AWS_REGION.api.aws/v1/agents` and sign the request with SigV4, the AWS request signature scheme. The workspace goes in a header. The curl options are:

```bash
--aws-sigv4 "aws:amz:$AWS_REGION:aws-external-anthropic" \
--user "$AWS_ACCESS_KEY_ID:$AWS_SECRET_ACCESS_KEY" \
-H "x-amz-security-token: $AWS_SESSION_TOKEN" \
-H "anthropic-workspace-id: $ANTHROPIC_AWS_WORKSPACE_ID"
```

**If you use Google Cloud (Anthropic managed),** both the project and the workspace ID are part of the path, and the bearer token comes from `gcloud`:

```bash
curl https://claude.googleapis.com/v1/projects/$ANTHROPIC_GOOGLE_CLOUD_PROJECT/locations/global/workspaces/$ANTHROPIC_GOOGLE_CLOUD_WORKSPACE_ID/invoke/v1/agents \
    -H "Authorization: Bearer $(gcloud auth application-default print-access-token)"
```

That fragment shows only the URL and authentication; the content type, version, beta header and body are added as on the other platforms.

| Platform | Authentication | Workspace in the example |
|---|---|---|
| Claude API | API key as bearer token | Not specified |
| Claude Platform on AWS | SigV4 | `anthropic-workspace-id` header |
| Google Cloud (Anthropic managed) | `gcloud` access token as bearer token | URL path |